A product manager, Ingrid, is choosing between two toolkits for a Linux desktop app with Zoom video built in. She has three questions for her engineers: how the app will be built, what it will look like, and how hard each option is to learn.

The Zoom plugin's SDK wrappers guide, in Anthropic's knowledge-work-plugins repository, answers each one in its Qt vs GTK comparison. On build systems, Qt apps build with CMake or qmake, while GTK apps build with CMake, which makes CMake the option common to both. On appearance, Qt gives a platform-native look and feel, whereas a GTK app follows the GTK theme. On difficulty, the guide rates both learning curves as moderate.

By the guide's rating, learning effort does not separate the two. If Ingrid wants a platform-native appearance or her team already uses qmake, the comparison lists both under Qt.